During a pause of label reads, which Anthropic can impose because they are part of the beta, a rule on a Claude Enterprise Inference hooks AI security server gets no label information for files that can hold a Microsoft Purview label. The same happens when a single read is skipped or doesn't complete, and someone can construct a file to trigger the failure. Allowing such uploads lets labeled files through, whereas denying them blocks harmless files at times. The file frame marks the situation as `not_checked` in `sensitivity_labels.type`.